Anthropic's case study of Shortcut, the spreadsheet tool from Fundamental Research Labs, calls spreadsheet tasks deceptively complex for AI agents. A single financial model can contain hundreds of thousands of related cells across multiple sheets, and it lacks the scaffolding typically afforded to coding agents. The work involves extracting data from documents, creating formulas across interconnected cells, detecting errors, and auditing models. Finishing or auditing a model requires both accuracy and an understanding of how sheets relate to each other.